Leaving the workspace out of the base URL is required for several calls on Claude Models on Google Cloud (Anthropic managed). Reading the Activity Feed works this way, and so do the endpoints that manage workspaces. One more API follows the same URL rule and carries a role restriction too, since `roles/claude.admin` is the only one of the three predefined IAM roles that allows it: the Safety Cases API (beta).